**Q: Claude Code, gateway setup, "Fast mode is currently unavailable." Which env var fixes it?**

Set `CLAUDE_CODE_SKIP_FAST_MODE_NETWORK_ERRORS=1` before you start Claude Code:

```bash
export CLAUDE_CODE_SKIP_FAST_MODE_NETWORK_ERRORS=1
```

That variable restores fast mode, the faster and higher-priced configuration you toggle with `/fast`, in both gateway configurations that produce this message. One is pointing `ANTHROPIC_BASE_URL` at the gateway while `ANTHROPIC_API_KEY` is a gateway-issued key that isn't in Anthropic API key format. The other is having `CLAUDE_CODE_DISABLE_NONESSENTIAL_TRAFFIC` set.

The variable changes only the availability check on the client. If your organization actually has fast mode disabled and the API rejects a fast mode request, Claude Code retries at standard speed and turns fast mode off.